**Recipe: an A/B test across Opus versions under one Priority Tier commitment (Python SDK)**

A team holds a Priority Tier commitment on Claude Opus 4.7 and wants to compare that model with other Opus versions offline. Priority Tier is the Claude API's legacy service tier for prioritized handling, backed by committed token capacity that is no longer sold.

On the Claude API, the Messages API supports service tiers on four Opus models: Claude Opus 4.5, Claude Opus 4.6, Claude Opus 4.7, and Claude Opus 4.8. The test covers all four. A commitment names one model version, so the team's prioritized capacity belongs to Claude Opus 4.7 and does not extend to the other three.

That makes the Claude Opus 4.7 arm the one to watch. With a commitment in place, Messages API requests use Priority Tier by default, so test prompts would draw on the capacity that production depends on. Setting `service_tier="standard_only"` limits a request to standard capacity, the best-effort tier.

```python
import anthropic

client = anthropic.Anthropic()

OPUS_MODELS = [
    "claude-opus-4-5-20251101",
    "claude-opus-4-6",
    "claude-opus-4-7",
    "claude-opus-4-8",
]

for model in OPUS_MODELS:
    message = client.messages.create(
        model=model,
        max_tokens=1024,
        messages=[{"role": "user", "content": "Summarize the rules of chess."}],
        service_tier="standard_only",
    )
    print(model, message.usage.service_tier)
```

Every arm now runs on standard capacity. The printed `usage.service_tier` value reports the tier that was assigned to each request.

Production calls to Claude Opus 4.7 need no change. They can omit the parameter or pass `"auto"`, the default, which uses Priority Tier capacity when it is available and falls back to other capacity when it is not.